**Q: I keep seeing a "statistical-analysis" skill mentioned alongside Claude's data tools. Where does it live, and what's in it?**

It belongs to the Data Analyst plugin in Anthropic's knowledge-work-plugins repository on GitHub, at `data/skills/statistical-analysis/SKILL.md`. You get it by installing the plugin:

```
claude plugin marketplace add anthropics/knowledge-work-plugins
claude plugin install data@knowledge-work-plugins
```

The statistical-analysis skill covers descriptive statistics, trend analysis, outlier detection and hypothesis testing. It also includes guidance on when to be cautious about statistical claims. Its front matter, the metadata block at the top of the file, marks it `user-invocable: false`. The Data Analyst plugin is designed primarily for Cowork, Anthropic's agentic desktop application, and it also works in Claude Code.